# Troubleshooting vault credentials and API errors in the Anthropic Terraform provider

These entries apply to the Anthropic Terraform provider, which is in beta, and to its `anthropic_beta_vault_credential` resource, which supplies credentials that Managed Agents use for services such as MCP servers.

**Symptom: you rotated a secret, but the new value was not sent.**
Secret arguments such as `token_wo` are write-only, meaning Terraform sends them to the API without storing them. A changed value is invisible to Terraform, and the API does not give secrets back. Each such argument has a `_wo_version` partner for this purpose. Change `token_wo_version` (or the partner of whichever write-only argument you updated) and apply again.

**Symptom: the agent's MCP server isn't paired with the credential.**
Compare two URLs: `mcp_server_url` on the credential and the URL in the agent's `mcp_servers` entry. Matching is done by URL alone, so the two have to be the same.

**Symptom: an apply fails with an error from the API.**
The provider passes along four details: the error's message, its type, the endpoint involved, and the request ID. To report the problem, file an issue at https://github.com/anthropics/terraform-provider-anthropic/issues and put the request ID in it.

**Symptom: a working configuration needs edits after a minor provider upgrade.**
The provider generally keeps to Semantic Versioning 2.0.0 conventions, yet a minor version can still carry backward-incompatible changes. Its beta status also means resource types and arguments can change in ways that call for configuration updates. Keep the lock file committed so that moving to a new release happens when you decide.